**Decision guide: where a piece of company data knowledge belongs**

When Claude generates a company's data analysis skill with data-context-extractor, a skill in the data plugin of Anthropic's anthropics/knowledge-work-plugins repository, the skill template fixes the layout. Its sections run as follows: SQL Dialect, Entity Disambiguation, Business Terminology, Standard Filters, Key Metrics, Data Freshness, Knowledge Base Navigation, Common Query Patterns and, last, Troubleshooting. These questions help place a finding among four of them.

**Does one word refer to several things?** Record it under Entity Disambiguation, which has the skill clarify what people mean. In the template's sample, to be adapted based on discovery, "User" covers both an Account (an individual login or profile) and an Organization (a billing entity that can have multiple accounts), and each meaning lists its table and ID field.

**Is it a number that the company calculates?** It goes in Key Metrics with five fields: a plain-English Definition, the exact Formula, a Source written as `[TABLE_NAME].[COLUMN_NAME]`, a daily, weekly or monthly Time grain, and Caveats for edge cases or gotchas.

**Is it detailed table documentation?** That lives in reference files, which Knowledge Base Navigation lists. Each domain has a `references/[domain].md` file. Entity definitions and relationships are in `references/entities.md`, and KPI calculations and formulas are in `references/metrics.md`.

**Is it something that goes wrong?** Troubleshooting divides into three parts:

- Common Mistakes pairs each mistake with an explanation and the correct approach.
- Access Issues gives a workaround for permission errors on a table and an alternative approach for PII-restricted columns.
- Performance Tips holds advice such as which column to filter by first.